**Q: I wrote one helper to approve or deny spend limit increase requests in Rust, with a single `match` returning either result. The arms have mismatched types. Is that expected?**

Yes. In the Anthropic Rust SDK the two methods return different types. Both are on the beta resource `client.beta().organization().spend_limits().increase_requests()`.

`approve(IncreaseRequestApproveParams)` sends `POST /v1/organizations/spend_limit_increase_requests/{spend_limit_increase_request_id}/approve`, and awaiting it returns `IncreaseRequestApproveResponse`.

`deny(IncreaseRequestDenyParams)` sends `POST /v1/organizations/spend_limit_increase_requests/{spend_limit_increase_request_id}/deny`, and awaiting it returns `BetaSpendLimitIncreaseRequest`, the same type that `retrieve` on this resource returns.

Handle each result inside its own arm, or wrap the two types in an enum of your own so that the helper has one return type.